**Claude for Excel: calculated columns use real formulas**

Claude for Excel writes actual Excel formulas, not static values, when it builds a calculated column. The user describes what should be calculated, and Claude produces formulas that reference the right cells and apply conditional logic, for example by job level or department. Because the formulas stay connected to the workbook's assumptions, the results update automatically if those assumptions change later. Claude for Excel is available on all paid plans.